**No sandbox found, but code may still be running**

Up to 6 minutes is how long sandbox code can go on running in a pod that shows `Terminating` on a `Ready` Kubernetes node, under self-hosted Claude Managed Agents. During that time, searching for an ended session's sandbox by session ID can come back empty. Deleting the pod a second time isn't a reliable way to shorten the wait, and adding `--force` merely hides the pod. The empty result comes from the dispatcher, which starts sandboxes on Kubernetes and deletes a session's sandbox minutes after that session ends.